"Finished" flashes on the screen of a game studio's quest-writing tool whenever the agent goes quiet, even when it is merely waiting for someone to approve a step. The Java code exits its loop on every idle notice from the Claude Managed Agents session.

An idle status event carries a stop reason. When that reason is `requires_action`, the session is waiting on the client, so the loop must stay open. Any other stop reason ends the tailing:

```java
for (var event : stream) { // direct iteration needs Java SDK 3.3.0+
    if (event.isSessionStatusIdle()) {
        if (!event.asSessionStatusIdle().stopReason().isRequiresAction()) break;
    }
}
```

`stream` is the result of `client.beta().sessions().events().streamStreaming(session.id())`. On `requires_action` the idle branch simply lets streaming continue; each paused tool call is answered at that call's own event, not at the idle event.